`com.anthropic.models.messages.CacheControlEphemeral` carries cache control for prompt caching in the Claude Java SDK. It is created with a builder that has an optional `.ttl(...)` setting, where TTL stands for time to live. That setting has two values: `CacheControlEphemeral.Ttl.TTL_5M` for five minutes and `CacheControlEphemeral.Ttl.TTL_1H` for one hour.

```java
import com.anthropic.models.messages.CacheControlEphemeral;

CacheControlEphemeral cache = CacheControlEphemeral.builder()
    .ttl(CacheControlEphemeral.Ttl.TTL_5M)
    .build();
```

Since the setting is optional, the `.ttl(...)` line can be dropped from the chain. The finished object is what `.cacheControl(...)` receives.